**What Claude Code does after 5 minutes of stream silence**

Five minutes without a single event on a response stream causes Claude Code to abort the stream and retry. Every provider has had this behavior by default since version 2.1.196, and users who don't want it can set `CLAUDE_ENABLE_STREAM_WATCHDOG=0` to switch it off. The mechanism responsible is named the streaming idle watchdog.